Some servers use a private certificate authority (CA) that depends on a cross-certificate held in the system store. That can clash with Claude Code, which discards system store cross-certificates when they certify one another in a loop. From Claude Code v2.1.316 onward, the discarding can be turned off for such a server by setting the environment variable `CLAUDE_CODE_DISABLE_LOOPED_CROSS_CERT_DROP` to `1` before launch. In Windows PowerShell:

```powershell
$env:CLAUDE_CODE_DISABLE_LOOPED_CROSS_CERT_DROP = "1"
claude
```